Profit and loss, cash flow and benchmarking each appear in two tool names of one QuickBooks connector for Claude. For profit and loss there are `profit-loss-generator` and `profit-loss-quickbooks-account`. Cash flow has `cash-flow-generator` and `cash-flow-quickbooks-account`, and benchmarking has `benchmarking-against-industry` and `benchmarking-quickbooks-account`. A seventh tool, `industry-recommendation`, sits alongside them. All belong to "[Retiring] Intuit QuickBooks", which leaves the directory on Dec 22, 2026.